Even a one-line instruction shows thousands of input tokens in a veterinary clinic's new automation, where Claude clicks around a desktop scheduling program. The developer wants to know what the baseline is and whether it can shrink.

That baseline comes from the computer use tool, which follows standard tool use pricing. Declaring `computer_toolset_20260801` with its default members adds about 4,500 input tokens to a request: about 4,590 on Claude Sonnet 5 and about 4,520 on the other supported models. The figure covers the definitions of the toolset's member tools and the tool use system prompt, so that prompt should not be counted a second time. If the clinic's workflow does not need the `zoom` member, disabling it with `configs` removes about 410 of those tokens. Screenshots returned in tool results are billed on top, as image input.